Picture a Claude Managed Agents (beta) session running overnight while a tool call pauses for approval. With no one watching, the C# client should deny it. Allowing all paused calls to keep things moving is never acceptable; an allow has to come from a person or from the developer's own rule. Whichever way the decision goes, it travels to the session as a `BetaManagedAgentsUserToolConfirmationEventParams`, which pairs the call's ID with the string `"allow"` or `"deny"`.

```csharp
BetaManagedAgentsEventParams denial =
    new BetaManagedAgentsUserToolConfirmationEventParams { ToolUseID = call.ID, Result = "deny" };
await client.Beta.Sessions.Events.Send(session.ID, new() { Events = [denial] });
```